**I called Delete file on a project attachment and figured the user's original upload went with it. A coworker says no. Who's right?**

Your coworker is closer. In a claude.ai project in the new projects experience, when a user attaches a file to a message, the project holds its own copy of it. The Compliance API's Delete file endpoint, given the attachment's current ID, deletes that copy, but the file the user uploaded can be left behind. Removing the entire project with Delete project doesn't change this, because that call can leave the upload too. Treat the project's copy and the user's upload as separate items, and export the attachment first if you need to keep it.